Keeping the checking of work apart from the making of it is beyond what one prompt can achieve. In the Claude Managed Agents beta, the separation comes from two properties of a second agent: its context window starts fresh with only the rubric and the artifact in it, and the platform holds the loop until each rubric criterion has received a verdict from it. That second agent is the Outcomes grader, which reviews what the writer agent produced.